A fall in measured recall after switching the model behind a code-review pipeline can look like weaker bug finding, since fewer of the real bugs appear in the report. When the new model is Claude Opus 4.8 and the harness was tuned for an earlier model, the probable cause is the harness itself. Anthropic's internal evals show Claude Opus 4.8 ahead of prior models on both recall and precision, so an initial dip is most likely a harness effect and not lost capability.